Furious that a hobbyist printed a handful of T-shirts with her studio's cartoon character, an animator wants the letter to demand everything at once: money, destruction of stock, a public apology and the hobbyist's social account. Her in-house counsel thinks that could backfire.

The cease-desist skill in Anthropic's ip-legal plugin (claude-for-legal repository) supports counsel's caution. In Step 4 of send mode, where the remedies are chosen, it requires the demand in a cease-and-desist letter to be proportionate to the harm. Its reason is that "an overbroad demand is evidence of bad faith if the matter is ever litigated." The skill also notes that sending such a letter is a first step toward litigation and that overbroad or bad-faith assertions can be used against the sender. Counsel should pick only the remedies that match the harm done.